A consultant is drafting a pitch that promises a client brand-new product lines from AI agents within a year, and a colleague asks whether buyers actually expect that. The 2026 State of AI Agents Report on claude.com suggests few do. When it asked which measurable outcomes organizations expected from AI agents over the next 12 months, the four least chosen were revenue growth or new revenue streams (29%), faster time-to-market for products or services (27%), stronger compliance or risk management (23%) and creation of new products, services or business models (19%).

New products and business models sat at the bottom of the list, while increased efficiency or faster task completion led at 44%. A pitch built on new offerings addresses the outcome that the fewest respondents expected in that time frame.